Task budgets are a beta feature of Claude Platform, enabled by sending the beta header `task-budgets-2026-03-13`. Four platforms offer the beta: the first-party Claude API, Claude Platform on AWS (which Anthropic operates), Google Cloud Vertex AI and Microsoft Foundry. Amazon Bedrock is the one platform of the five that does not support task budgets.